**Q: I'm trying to match the look of Canopy from Anthropic's re:Invent 2025 demo. What are the values for the main content area and the selected sidebar item?**

The build plan for Canopy, in the archived `anthropics/riv2025-long-horizon-coding-agent-demo` repository, gives the main content area a warm off-white background, #FAF9F6, and 24px of padding. Content has a maximum width of 1400px and is centered on large screens. The area itself is fluid, fills the remaining space and scrolls independently.

In the sidebar, the active item gets an accent background of #D4A373 at 20% opacity.